**curl's `-N` flag with the hosted Claude Agent SDK server**

`-N` turns off curl's buffering. The "Hosting your agent" cookbook uses it whenever it posts a prompt to its server for the Python Claude Agent SDK research agent, because that server replies with a `text/event-stream` of SDK messages. With the flag set, each event prints at the moment it arrives.

```bash
curl -N -s -X POST http://localhost:8000/sessions/demo-1/messages \
-H 'Content-Type: application/json' \
-d '{"prompt":"Tell me more about the second one."}'
```